**`prepare_query_anndata` and `load_query_data`**

`prepare_query_anndata` and `load_query_data` are the two `scvi.model.SCANVI` calls that map query data to a scANVI reference in the label transfer workflow of the scvi-tools skill, in Anthropic's bio-research plugin. The first prepares the unannotated query `adata_query` against the trained reference model `scanvi_ref`, and the second creates a query model from that reference. The skill describes the fine-tuning that follows as optional but recommended.

```python
scvi.model.SCANVI.prepare_query_anndata(adata_query, scanvi_ref)

scanvi_query = scvi.model.SCANVI.load_query_data(
    adata_query,
    scanvi_ref
)

scanvi_query.train(
    max_epochs=100,
    plan_kwargs={"weight_decay": 0.0}
)
```